**We don't run Kubernetes, just one VM. Is the Helm chart the only way to install an MCP tunnel?**

No, Docker Compose covers your case. The tunnel stack for MCP tunnels on Claude Platform (research preview) consists of cloudflared, Cloudflare's tunnel connector, and Anthropic's routing proxy, both running in your network. Install it with Docker Compose on a single host such as your VM, or for local testing. The Anthropic Helm chart is the choice when you deploy to a Kubernetes cluster. If tunnels are new to you, begin with the MCP tunnels quickstart, which pairs Docker Compose with a sample Model Context Protocol (MCP) server. It is the shortest path to a working tunnel, and it is the recommended start before you configure a production deployment.